**Q: I've been running the example app for Zoom's React Native Meeting SDK, and the field says "Password Optional", yet I can't join when I leave it blank. Am I right that the example's code is blocking me rather than the wrapper's type?**

Yes, that matches what the Zoom plugin for Claude records in its React Native Meeting SDK notes (anthropics/knowledge-work-plugins). The example UI prompts "Password Optional", but the example's code blocks the join if the password is empty. The notes call this a mismatch between the example's UX and the API shape.

The wrapper's type does allow `password` to be optional. That does not guarantee that a join without a password will succeed, because the notes add that runtime behavior depends on how the meeting is configured.